**Which Claude models came with the Azure-hosted Foundry launch, and what could they do?**

Two models were offered to start: Claude Opus 4.8 and Claude Haiku 4.5. When Anthropic announced that Claude was generally available in Microsoft Foundry, hosted on Azure, it said that both were available in the Messages API with core capabilities, giving prompt caching and extended thinking as examples. That was the initial lineup rather than the full set of Claude API features. For the full feature set, or for a model that was not on Azure yet, Anthropic's changelog directed Foundry customers to the hosted on Anthropic option.